**Choosing a timeframe when asking Claude about donations**

A window of one to three years works well when asking Claude to go through a donor's giving in Raiser's Edge NXT. Whatever the window, the request should state it. A question about John Doe's donations, for example, would say "over the past year" and could ask for amounts, dates and campaigns. Naming the period is the recommended practice for gift history requests made through Claude's Blackbaud connector.